**Azure-hosted Foundry: is Claude Opus 4.7 OK with `output_config.effort`?**

Claude Opus 4.7 isn't listed for effort there. Microsoft Foundry (hosted on Azure) supports the effort parameter, which controls how many tokens Claude spends on a response, for seven models: Claude Opus 5.5, Claude Opus 5, Claude Opus 4.8, Claude Sonnet 5.6, Claude Sonnet 5.5, Claude Sonnet 5 and Claude Haiku 5.5. The listing covers the Messages API only, with no Managed Agents entry.

This is a shorter list than the one for Microsoft Foundry (hosted on Anthropic), which has eighteen models and does include Claude Opus 4.7. No Claude Fable or Claude Mythos model is on the Azure-hosted list.